**Three systems that cannot send a reminder: MYOB, Zoho Books and Airwallex compared**

In the invoice-chase skill of Anthropic's Small Business plugin, MYOB, Zoho Books and Airwallex share one limit. None of them can deliver a payment reminder, so each reminder goes out through the mail connector or comes back as copy. They differ in what they hand Claude to build that reminder with.

| | MYOB | Zoho Books | Airwallex |
|---|---|---|---|
| Sending | Cannot send | No send-reminder tool | Airwallex Billing has no API to email an invoice |
| Link for the reminder | None listed | Hosted `invoice_url` | `hosted_url`, or `pdf_url` when there is no hosted page |

MYOB supplies the least about the person. It is read-only, covers three financial years, and returns per-customer outstanding balances with at-risk flags plus standard payment terms, but no email address or phone number. The skill therefore tells Claude to match each name to a contact in Gmail, Microsoft 365 or the CRM before drafting. Customers without a match are reported by name instead of being dropped quietly from the run.

Zoho Books includes the address in the invoice row. Calling `list_invoices` with `status=overdue`, sorted by `due_date`, returns rows carrying `due_days`, `balance`, `customer_name`, `email`, `reminders_sent`, `last_reminder_sent_date` and `invoice_url`. The per-customer total comes from `list_contacts` with `filter_by=Invoice.OverDue`.

Airwallex's pay link depends on the kind of invoice. Only `CHARGE_ON_CHECKOUT` invoices have a `hosted_url`. An `OUT_OF_BAND` invoice, meaning one paid by bank transfer, may carry only `pdf_url`, which then goes into the reminder in place of the hosted page.